**Picked the wrong workspaces for my Claude OpenTelemetry destination. Delete and recreate?**

There's no need. A destination, the saved observability endpoint that receives Claude API spans, can have its workspace coverage edited after creation:

1. Open the OpenTelemetry settings page in the Claude Console, at https://platform.claude.com/settings/opentelemetry.
2. Make sure the **Workspace** filter shows **All**.
3. Click the destination.
4. Change the **Workspaces** section, where the options are **All**, **Selected**, and **All except**.
5. Click **Save**.

The filter in step 2 is part of the procedure, so check it before you click the destination. In a Claude Console organization, changing destinations takes the admin role.